**Q: Entra won't let me save `https://api.anthropic.com` on my app registration. Is my account missing a role?**

The likelier cause is a Microsoft Entra ID restriction on the URI itself. Entra limits `https://` identifier URIs to domains that your own tenant has verified, so most tenants cannot register `https://api.anthropic.com`.

For the app registration that represents the Claude API audience in Workload Identity Federation (WIF), use the `api://<APP_ID>` format, where `<APP_ID>` is the registration's client ID. Entra accepts that format everywhere. With the ID stored in `APP_ID`, this Azure CLI command sets the URI and also requests v2.0 tokens:

```bash
az ad app update --id "$APP_ID" \
  --identifier-uris "api://$APP_ID" \
  --set api.requestedAccessTokenVersion=2
```